Readiness on the Claude side, ahead of connecting an Azure Key Vault key, starts with your role. Claude Enterprise calls for an Owner or Primary Owner, who should know that some features turn off or change, while Claude Platform calls for an Organization Admin. The organization then needs three things in place: Anthropic's approval for Access Transparency, the Compliance API switched on, and customer-managed encryption keys (CMEK) turned on.